**How to submit a plugin to the Claude directory**

A plugin for Claude packages MCP connectors, Agent Skills, or both. These steps follow the process that Anthropic described on September 25, 2026 for its directory submission portal, the developer portal through which plugins reach the Claude directory.

1. **Confirm that you are eligible.** The portal is open to developers on paid Claude plans.

2. **Build the plugin and pick one of two submission paths.** For a single MCP connector, you point the portal to your remote MCP server. For a plugin bundle, you combine MCP servers and skills, host them on GitHub, and submit the repo.

3. **Submit and let auto-validation run.** Every submission is checked and safety-scanned as soon as you send it, which lets you catch issues early.

4. **Follow the review.** The portal shows three things: where your plugin stands in the review process, the results from the safety scan, and recommended changes.

5. **Wait for approval.** A plugin is listed in the Claude directory only once it has been approved.

6. **Choose your launch moment.** After approval, the timing is yours, because you decide when to publish the plugin in Claude.

Steps 3 through 6 apply to both paths. Whether you submit a remote MCP server or a GitHub repo, the portal guides you from submission to launch.